"My card payment won't go through" could reach its final label after two decisions in an example Claude routing hierarchy. The first decision is broad: the ticket belongs to Billing Questions rather than Technical Issues or General Inquiries. The second picks among Invoice Clarification, Payment Processing and Refund Requests, where Payment Processing fits. The component that makes the broad choice is the top-level classifier, and the one that refines it is the sub-classifier, which each of the three categories has.